**Is it one option per request in the Anthropic Go SDK? For a single call I want a different header value and an extra JSON field at once.**

You can list several options after the params. Suppose the client was created with `option.WithHeader("X-Some-Header", "custom_header_info")`, which adds that header to all its requests. This call makes both changes:

```go
client.Messages.New(ctx, params,
	option.WithHeader("X-Some-Header", "some_other_custom_header_info"),
	option.WithJSONSet("some.json.path", map[string]string{"my": "object"}),
)
```

`ctx` is your context and `params` your `anthropic.MessageNewParams`. The first option overrides the client's value for `X-Some-Header`. The second adds an undocumented field to the request body, and its first argument is a path written in sjson syntax that says where the value goes.